**When I pin a package version for an environment in the Claude platform's beta Environments API, will it check that the version is real for me?**

Don't count on that. With the `BetaPackagesParams` object, which specifies the packages available in an environment, validating that both the package and the version exist is your responsibility as the caller.

Write each version using the semantics of the package manager involved. For `pip`, a pinned version looks like this:

```
package==1.0.0
```

Versions are optional. A package listed without one is installed at its latest version.